Sketching the login flow for a wedding-speech helper, an engineer counted two token trades before any pod on Azure Kubernetes Service (AKS) could call Claude: one with Microsoft and one with Anthropic. She asked whether the Microsoft trade could be dropped.

It can. Workload Identity Federation (WIF) on Claude Platform offers a Kubernetes path as an alternative to Entra Workload Identity. With WIF for Kubernetes, the pod presents its Kubernetes-projected service account token straight to Anthropic and skips the Microsoft Entra exchange.

The choice changes what gets registered. A federation issuer is Anthropic's record of who signs the incoming tokens. The projected token is signed by the AKS cluster's OpenID Connect (OIDC) issuer, so that cluster issuer is the one to register with Anthropic. The Microsoft Entra tenant is registered as the issuer only on the Entra-mediated, two-hop path.